Forty machines in a 3D-printing workshop share a folder of settings files on the shop's own server. Today the owner copies a file into a chat with Claude, pastes the revised version back, then runs a slicing command by hand to test it.

Two client-side tools on the Claude API remove the copying. With bash, Claude emits shell commands and the developer's harness, the program that handles Claude's tool calls, executes them. With text editor, Claude views, creates and edits files through the developer's implementation. Because the workshop's own code does the executing, the work happens on the server where the settings live: text editor changes a nozzle temperature in a file, and bash runs the test slice.

Anthropic supplies a reference implementation for each of the two tools.